Two platforms that offer advisory token budgets for agentic loops leave out a whole model family: Claude Platform on AWS and Microsoft Foundry (hosted on Azure) show no Mythos entry. A developer who wants the task budgets beta with that family turns to Foundry (hosted on Anthropic), Claude Models on Google Cloud in its Anthropic managed or Google managed form, or the Claude API. All of these support task budgets in the Messages API on Claude Mythos 5, Claude Mythos 5.1 and Claude Mythos 5.2.